An unhappy customer might complain about a product and ask to swap it in the same ticket. Two labels from Anthropic's example routing prompt could plausibly fit, `Support, Feedback, Complaint` and `Refund/Exchange`, while the third allowed label, `Order Tracking`, would not. Claude is instructed to choose whichever intent is most applicable and to output that one alone. The prompt sets this limit with the line "A request may have ONLY ONE applicable intent."